**Worked example: one workload, two providers**

A team runs self-hosted Claude Managed Agents and wants Claude Opus 5.5 in fast mode together with async tools. Its server currently sends model calls to the team's own model gateway (`inference.provider` is `gateway`, using the `anthropic-messages` format), and the team is evaluating Microsoft Foundry (`foundry`).

**On the gateway.** With this format, as with `anthropic`, the server accepts fast mode for Claude Opus 5.5 by default. The same default covers Claude Fable 5.2 and Claude Opus 5. An older agent on Claude Opus 4.6 can hold the setting but runs at standard speed, and one on Claude Opus 4.8 has it refused, matching the Claude API. Async tools are the obstacle: with `gateway`, sessions should be created without `async_tools` (`asyncTools` in Java and PHP, `AsyncTools` in C# and Go).

**On Foundry.** Async tools are available with `foundry`, just as they are with `anthropic`, `bedrock` and `vertex`. AWS GovCloud is the other case where the field is left out, and it plays no part in this comparison. Fast mode takes some setup. The team deploys `claude-opus-5-5-fast` in Microsoft Foundry under that same name, registers it in the settings file and applies the change:

```yaml
models:
  settings:
    claude-opus-5-5-fast: {}
```

Each agent then names `claude-opus-5-5-fast` as its model and drops the `speed` field that it used to request fast mode through the gateway.

**Outcome.** Of the two options, only Foundry covers both requirements, at the cost of deploying a separate model and updating the agents.